Declan coordinates bookings for a regional theatre company that has a Claude Team plan. A friend told him that Claude can work with a computer, but he cannot find the feature in his account and assumes something is broken.

The feature is called computer use, and two things can explain its absence. First, it is rolling out gradually in beta to Claude Team and Enterprise plans, so it may not have reached his organization yet. Second, it stays off until an Owner or Primary Owner turns it on for the organization. Declan holds neither role, so his next step is to ask someone who does, such as the theatre's general manager if she is the Primary Owner. The same rule applies on Enterprise plans: computer use remains off until an Owner or Primary Owner turns it on.